Blank rows are appearing in a school's timetable importer, yet the alerts, which fire on HTTP errors and SDK exceptions, have stayed quiet. The importer sends teachers' availability emails to Claude Opus 5.6 with a JSON schema, and every request shows up on the bill.

This is how a structured outputs failure looks on Claude Opus 5.6 and Claude Sonnet 5.6. When the output never matches the schema, the Claude API answers with a billed 200 whose `stop_reason` is `"schema_enforcement_failed"`. In the Batches API, that result is marked `succeeded`. The SDKs do not raise an API error for it and do not retry it. The importer has to compare `stop_reason` with `"schema_enforcement_failed"` on each response, batch results included, and discard the matches. Amazon Bedrock behaves differently and reports the failure as a 400, or as an `error` event on a stream.